For a quarterly review, engineering manager Farid wants a single sentence: how many merged changes involved Claude Code, and what fraction of the total that is. A colleague warns him that a pull request with one assisted line is hardly the same as one written mostly with the tool.

The summary metric "PRs with Claude Code" gives Farid both numbers. It appears in the analytics dashboard at claude.ai/analytics/claude-code for Claude for Teams and Claude for Enterprise plans and draws on contribution metrics, which are in public beta and need a connected GitHub organization. The metric counts merged pull requests that contain at least one line of code written with Claude Code. One card shows the count, and another shows the share of all merged PRs. The colleague's caution applies: a single line is enough for a pull request to qualify.